**Q: What was Claude supposed to be able to do through Agents for Amazon Bedrock?**

Anthropic's September 2023 announcement said that Agents for Amazon Bedrock, a feature then in preview, let Claude take on a more expanded role as an agent. It named five abilities: understanding user requests, breaking complex tasks into multiple steps, carrying on conversations to collect additional details, looking up information, and taking actions to fulfill requests. The feature could orchestrate and perform API calls using AWS Lambda functions. Anthropic made these statements about Claude on Amazon Bedrock as of September 28, 2023, without naming a particular model version.